Prompt steering for adaptive thinking uses text, such as `Please think hard before responding.`, to nudge how much Claude reasons on a Claude API request. It is sensitive to exact words, so a phrasing that produces no effect should be swapped for a more direct one. Asking for less thinking carries a risk: quality can fall on tasks that need the reasoning. On Claude Fable 5.2, Claude Sonnet 5.5 and Claude Haiku 5.5, a prompt doesn't reliably reduce thinking, and lowering effort is the alternative.